**Q: I get the envelope model in Anthropic's CMEK, but I'm curious about the crypto standards underneath. Is there a deeper write-up, something that covers FIPS?**

Yes. Anthropic publishes a whitepaper on customer-managed encryption keys (CMEK) in its Trust Center, at https://trust.anthropic.com/resources. That whitepaper is the reference for cryptographic standards such as FIPS.

It's the next thing to read once you know the basic design, in which data keys at Anthropic encrypt your stored data and your own key, held in AWS KMS, Google Cloud KMS, or Azure Key Vault, wraps and unwraps those data keys.